A job board sorts every new posting into categories with the Claude API, and the per-posting spend is too high. Its engineer has a scored test set and a jumble of ideas (switch models, shorten the prompt, look at caching) with no sense of which to try first.

When lower cost is the objective of a `/claude-api hillclimb` run, the loop of changes scored against a fixed eval, the levers have a set search order:

1. Caching health
2. A prompt audit
3. A model × effort staircase walk
4. A prompt climb on the frozen model
5. A down-left re-probe
6. A registered joint confirm

The engineer therefore examines caching and audits the prompt before comparing models and `effort` settings. This order is for runs where cost reduction is the goal itself; a ceiling on the loop's own spend does not call for it.